**Memory versions and redaction with `self_hosted` environments**

Memory versions, redaction, and viewing or editing in the Console are memory store features of Claude Managed Agents that work the same for `config.type: "self_hosted"` sessions as for cloud sessions. They carry over because the store on Anthropic's side remains the source of truth. What sits in the developer's sandbox is a working copy that the SDK worker, `EnvironmentWorker`, downloads and syncs. The agent's reads and writes of memory appear in the session's event stream as ordinary tool events.